The morning after signing in to his organization from Claude Code, Diego asks Claude to install a package on his Mac, and the command fails. The same install worked yesterday.

The likely cause is **Allowed egress hosts** on the **Capabilities** page of the Enterprise Admin Console, which his admin filled in for Claude Desktop. When this list is filled in, Claude Code runs Claude's shell commands in a sandbox on macOS, Linux, and WSL2. A command that needs a host outside the list fails, and a package install is a typical case. Diego's admin reviews the list under **Organization settings > Desktop 3P** so that it covers the hosts developers need.

Two kinds of list have no effect in the terminal: a list that has a `*` entry, and a list whose only entries are **Package managers** and **Public web pages (web fetch)**.